`validate_command`, the example Python allowlist check for the Claude API bash tool, errs in both directions. It is too strict for many workflows, because `&&` chaining, pipes and redirection written with spaces are all rejected, even though Anthropic's other bash tool examples use them. It is also too loose, because an operator attached directly to a word, as in `cat data.txt|grep x`, is not detected. Each application has to decide which commands and operators it allows, and real control comes from isolating the session in a container or a virtual machine.